A marketing consultant on a paid Claude plan connects an outside writing tool to her account. Later she notices charges against her usage credits, although her plan's limits seem barely touched.

That outcome is within the terms. Anthropic may, at its discretion, allow paid subscribers who have enabled usage credits to use certain third-party tools to reach services included in paid subscription plans. It reserves the right to draw that use from usage credits rather than from subscription limits, and the user is responsible for any usage credit charges incurred this way. The permission is discretionary and covers only certain tools.

The preferred route for third-party tools is API key authentication through Claude Console or a supported cloud provider, or linked billing in apps that offer it.